Run the tests, read the failure, patch the file, run the tests again: a coding agent built on Claude typically makes another API call for each of these steps. A tutoring chat that lasts dozens of turns around an uploaded textbook chapter repeats content in a similar way, along with its long instructions. The agent performs better, and the chat costs less and responds faster, when the repeated prefix is reused through prompt caching.